**Mid-conversation system messages under compaction**

Mid-conversation system messages are `role: "system"` entries inside `messages` on the Claude API. When they sit among the turns being compacted (beta, `compact-2026-09-04`, on models such as claude-opus-5-6), they are summarized along with everything else. Their text instructions stop applying, and so do any per-message effort levels they set. Tool changes are treated differently and can carry over, using the `inline-tools-2026-09-15` beta header.